A fitness coaching app trims its list of backup models from three to one in a new release. Afterward, some returning users' conversations raise an error, while new conversations work. The app restores a saved number for each chat.

That number is the index of a `BetaFallbackState`, which the client-side refusal fallback middleware in the Claude SDKs (beta; Python, TypeScript, C#, Go, Java, PHP, Ruby) uses to remember which fallback entry took over after a refusal. The index marks a position in the list and does not name a model. A state used with a shorter list therefore raises an error.

When the list shrinks, the developer should stop restoring indexes saved under the longer one and give those conversations a new state. The same care applies when one state is shared between clients whose fallback lists differ in length.